An ID that begins with `mcpd_` identifies a connector's listing in the connector directory, and it can be read from the `directory_connector.id` field of a Connector Request or a Connector Request Block. In the beta Connectors API for Claude Enterprise, this value tells Approve Connector Request which connector to approve: it goes into the URL as the path parameter `directory_connector_id`.